**Q: Can a Claude Desktop export from one agency be imported while I'm signed in to another? It's just a zip file, right?**

It can't. A Claude Desktop export zip file for Claude for Government carries your tenant's ID as a label. A tenant is your agency's Claude for Government deployment. When you import the file, Claude Desktop checks that the label matches the tenant you're signed in to, so you need to be signed in to the same tenant on both computers.

If the label doesn't match, you see the message "That export was made in another organization." The fix is to choose a zip file that was exported in your own tenant.